One checkbox remains on a robotics lab's migration list: leftover secrets from the retired link between Claude and the test-rig logs. The lab ran that link twice, once on Kubernetes and once on a bench computer, and both copies left credentials behind.

After an MCP tunnel marked "This is a beta tunnel" in Claude Enterprise has been replaced and archived, each old install's credentials get deleted. On the Helm install, the engineer deletes the old Secret, which by default is named `mcp-tunnel` and lives in the `mcp-tunnel` namespace. On the Docker Compose install, the engineer deletes the old install's `data/` directory, spelling out its full path. In both cases the commands must not name `mcp-tunnel-3`, since that name belongs to the new install that members now depend on.